**List prices in the Claude Cookbook's latency optimization notebook**

The `PRICE` table in the Claude Cookbook's latency optimization notebook records Claude API list prices as of October 16, 2026, in dollars per million tokens. Each of the three models has four rates: input, cache write, cache read and output. Cache writes and cache reads are the prompt caching rates, and they differ from model to model.

```python
OPUS, SONNET, HAIKU = "claude-opus-5-5", "claude-sonnet-5-5", "claude-haiku-5-5"

PRICE = {
    OPUS: {"input_tokens": 4.00, "cache_write": 5.00, "cache_read": 0.20, "output_tokens": 20.00},
    SONNET: {"input_tokens": 2.00, "cache_write": 2.50, "cache_read": 0.10, "output_tokens": 10.00},
    HAIKU: {"input_tokens": 0.10, "cache_write": 0.125, "cache_read": 0.01, "output_tokens": 0.50},
}
```